`multiagent_20261001` is the type of the `multiagent` configuration on an agent in Claude Managed Agents (beta), and its three optional members have different defaults. `workflows` defaults to enabled, and so does `subagents`. `advisor` defaults to disabled, and enabling it requires a `model`. The configuration below therefore has workflows and subagents on and the advisor off:

```json
{ "multiagent": { "type": "multiagent_20261001" } }
```